Usage for an individual subagent's thread is available on the thread object in Claude Managed Agents (beta). In a multiagent session, each subagent's event stream is a session thread, and retrieving one yields its `usage`, `stats` and `status`. The same response includes `parent_thread_id` and a snapshot in `agent`. The operation that fetches it is GetThread, at `GET /v1/sessions/{session_id}/threads/{thread_id}`, which Python and TypeScript call as `client.beta.sessions.threads.retrieve`.